Updating a workspace's rate limits from Python became available on 2026-10-20, in release 1.16.0 of anthropic-sdk-python. Claude Code managed settings followed on 2026-11-19 in release 2.11.0, and External Storage arrived as a beta addition on 2026-11-23 in release 2.13.0. All three capabilities sit in the Admin API of Anthropic's Python SDK, with External Storage in its beta.